**Decision guide: matching a symptom to a first check**

The Zoom plugin in anthropics/knowledge-work-plugins ships a common-issues guide for React Native as part of its video-sdk skill. It spans session join failures, inconsistent event callbacks, helper method errors, platform build problems, Windows deep-path build failures, Metro resolution errors and Android SDK detection. The questions below sort four of those cases by how far a Zoom Video SDK app gets before it fails.

**Does the React Native CLI fail to find the Android SDK or adb?** Look at the project and shell configuration. The project needs `android/local.properties` containing a valid `sdk.dir`. The shell used for `react-native run-android` needs `ANDROID_HOME` and `ANDROID_SDK_ROOT` set, and its PATH needs `platform-tools`.

**Does a red screen report a module that cannot be found?** If Metro, the bundler, cannot resolve `@zoom/react-native-videosdk` in `src/App.tsx` or the startup bundle, inspect how the dependency is declared. The guide gives the root cause as a relative local link (`../`) that no longer resolves once the project has been copied into another layout.

**Does the app start but fail to join a session?** Examine the JWT (JSON Web Token) for format, expiry and claims. Confirm as well that SDK init and provider setup finished before the join was attempted.

**Do helper methods return errors unexpectedly?** Confirm that the in-session preconditions for those helper calls are met, and check the permission state on the mobile OS again. For diagnosis, map the error enums and log them.